An analyst at a retail chain exports Claude chat project activity into a spreadsheet and notices that it stops at exactly 100 rows, although the company has many more projects. Her script reads one response and quits.

She is calling Get Chat Project Usage, the Claude API's beta endpoint at `GET /v1/organizations/analytics/apps/chat/projects`, which requires a Claude Enterprise plan and a key with the `read:analytics` scope. A successful (200) response is a JSON object with two top-level fields. `data` is an array of project activity rows. `next_page` is an opaque cursor, a string to be handed back unchanged, and it is null when no more results remain.

The default page size is 100, which explains the cutoff. Her script should collect `data`, send the `next_page` value as the `page` query parameter on the following request, and repeat until `next_page` is null. Setting `limit` as high as 1000 reduces the number of requests.